`ccr_agent_proxy_credential_rotated` is the Compliance API activity type that records the replacement of a Claude Code agent proxy credential's secret material, the secret that the proxy injects into requests to approved external services. The replacement keeps the same name, the same agent proxy profile and the same allowed hosts, but it has a new credential identifier. Everything that referenced the old credential now uses the replacement. The activity is returned by `GET /v1/compliance/activities`.